A freelance developer named Tomás wrote a custom skill and a hook last week, and neither appears to do anything. He wants one place to check whether something in his setup is faulty.

Running `/status` in Claude Code answers that from version 2.1.327. That release added a list there covering broken agent, skill, command and output style files, keybinding errors, an unavailable sandbox, ignored permission settings and hook matchers that never match. A broken skill file or a matcher that never matches would appear in that list.

The same release helps with a related puzzle, a setting that seems not to take effect. `/config` gained a note that appears when other settings override a row.